**Q: Is there a named feature for getting a backup model after a refusal if we host Claude Managed Agents ourselves? I'd like to know what to search for.**

Yes, it's called Model fallback. On self-hosted Claude Managed Agents, your server can request a fallback model for you. A fallback model is another model that takes over a request the first model refused.

Note the condition: this capability is described for the self-hosted form of Claude Managed Agents, and the party making the request is your server. It's still worth handling refusals in your event code. A refusal ends the turn, the session goes idle, and the `session.status_idle` event reports it, with `refusal` appearing in `stop_reason.type`, in `stop_details.type`, or in both.